Eligibility for zero data retention (ZDR) limits which end customers a company building on Claude can offer it to. On the models that the company's ZDR terms cover, the offer may go only to eligible business customers. Some end customers aren't eligible, and having user profiles does not make an end customer eligible. A further limit applies when an end customer serves Claude to customers of its own: ZDR can then cover only that end customer's internal use.